The example usage for `anthropic_beta_memory_store`, the Anthropic Terraform provider's resource for a named container of agent memories, is one resource block labeled `example_beta_memory_store`. It sets only two arguments, `name` and `description`, both with sample values, and leaves the other optional arguments unset.

```terraform
resource "anthropic_beta_memory_store" "example_beta_memory_store" {
  name        = "team-runbooks"
  description = "Runbooks the agent reads before acting and extends with what it learns."
}
```